An IT inventory clerk wants to keep the records of items attached to bookable office spaces in step with her own spreadsheet, adding entries, correcting them and clearing out old ones. Zoom Workspaces calls these records workspace assets. In the granular-scopes reference of the Zoom plugin, kept in Anthropic's knowledge-work-plugins repository, every asset endpoint is listed only with an `:admin` OAuth scope. Both Get a workspace asset and Get all workspace assets use `workspace:read:asset:admin`. Create a workspace asset uses `workspace:write:asset:admin`, Edit a workspace asset uses `workspace:update:asset:admin`, and Delete a workspace asset uses `workspace:delete:asset:admin`. Five endpoints thus map onto four scopes, and even reading assets has no plain form without the suffix.